**Grouping refusals by cause without parsing the reply text**

*I'd like a dashboard that counts declined requests by reason. My plan is to run regexes over Claude's wording. Does the Messages API offer anything more structured?*

It does, so skip the regexes. Check `stop_reason` first: a value of `"refusal"` marks a refusal response. Such a response also carries a `stop_details` object, which identifies the policy category that triggered the refusal, and that gives you something structured to group by.

The Messages API includes `stop_details` in refusal responses on every model. Your dashboard therefore needs no special cases if some traffic goes to `claude-opus-5-6` and the rest to `claude-haiku-5-5`. Read the object when `stop_reason` is `"refusal"`, as opposed to a value such as `"end_turn"`.